**`Skill names must be non-empty strings` in the Claude Agent SDK**

This message reports an empty name in the `skills` list, the option that names which Agent Skills Claude can invoke in a Claude Agent SDK session. The TypeScript SDK throws an `Error` reading `Skill names must be non-empty strings.` with a final period. The Python SDK raises `ValueError` reading `Skill names must be non-empty strings` with no period. The check runs in TypeScript Agent SDK 0.3.221 and later and in Python Agent SDK 0.2.129 and later.

```typescript
// TypeScript: triggers the message when passed to query()
const options = { skills: [""] };
```